Editors at a comic-book publisher browse past lettering jobs in a terminal tool that should fetch more only after someone presses Enter. Each job is a Message Batch, an array of Claude requests sent together. A loop that keeps pulling results on its own doesn't suit this.

Page objects from list methods in the Anthropic Python SDK have three methods for finer control. `.has_next_page()` tells whether another page exists, `.next_page_info()` gives the details that will be used to fetch it, and `.get_next_page()` fetches it:

```python
from anthropic import AsyncAnthropic

client = AsyncAnthropic()


async def show_more() -> None:
    first_page = await client.messages.batches.list(limit=20)
    if first_page.has_next_page():
        print(first_page.next_page_info())
        input("Press Enter for more")
        next_page = await first_page.get_next_page()
        print(len(next_page.data))
```

With the non-async `Anthropic` client, the `await` keywords are removed.